**Always allow** is offered, in Claude Desktop on 3P 20.12914.0 or later, in the question that a user sees when an MCP App (a connector's interactive widget) sends Claude a message in a chat or a task, as it is in Code sessions. Once the user picks it, Claude acts on that widget's messages without a click from the user, in every chat, task, and Code session that is open. An **Always allow** given in a Code session before the update then counts in chats and tasks too. Setting `mcpPersistentAlwaysAllowEnabled` or `mcpWriteToolsAlwaysAllowEnabled` to `false` takes the choice away.